A developer of a meeting-notes summarizer has a messy spreadsheet of Claude test runs and cannot see where the cheapest acceptable setup lies.

A model × effort grid gives the runs a shape. Rows are model tiers ordered by capability, with the strongest at the top. Columns are notches of effort, the Claude setting that raises cost within a tier, ordered low to high. Before measuring, she pre-registers a quality floor, meaning she commits in advance to the lowest eval score she will accept.

Quality rises, weakly, along both axes, so the cells that clear the floor form an upper-right region. The cheapest acceptable cell sits near that region's lower-left boundary. A staircase walk, which is a monotone path from the top-left corner, traces this boundary, so her summarizer runs go where the answer is likely to be.